**`output_config.effort`: scale and starting point**

`output_config.effort` accepts one of five levels in a Claude API request: `low`, `medium`, `high`, `xhigh` or `max`. When the request does not set it, the model's default applies. That default is `medium` for Claude Opus 5.6, Claude Sonnet 5.6 and Claude Opus 5.5, whereas Claude Opus 5 starts at `high`. A TypeScript SDK call that asks Claude Opus 5.6 for the top level:

```typescript
const response = await client.messages.create({
  model: "claude-opus-5-6",
  max_tokens: 16000,
  output_config: { effort: "max" },
  messages: [{ role: "user", content: "Is 1001 a prime number?" }],
});
```